For a cycling app's training plans, a Go backend uses a home-made "ask the senior model" tool. Claude calls it, the backend sends a second request to another Claude model, and the answer is packaged and returned. The developer wants to delete that relay code.

The advisor tool on the Claude API fits. It is in beta and it is server-side, so it involves no `tool_result` round-trip from the client: the backend has no handler to write and no result to send back for it.

In the Go SDK, the request goes through `client.Beta.Messages.New` with the beta flag `anthropic.AnthropicBetaAdvisorTool2026_03_01`. The top-level model is the executor, for example `claude-sonnet-5-6`, and the model set on `BetaAdvisorTool20260301Param` is the advisor, for example `claude-opus-5-6`. The advisor must be greater than or equal to the executor, and invalid pairs return a 400 error.